**Local files after a Cowork project reaches your account**

No folder or file is uploaded or deleted, and past sessions on the computer still show under the project in Claude Desktop, when a folder-based Claude Cowork project is moved to the Claude account. What travels is the name, the description, the instructions with any Google Drive links, and, provided account memory is on, a copy of the project's memory. Where the local project is linked to a project in Claude, that Claude project receives the description and instructions instead.